**What name does the second project get, and which container starts first? Claude Enterprise MCP tunnel, Docker Compose, no-gap change.**

The proxy starts first, under a timestamped project name. From the install's deployment directory, save the current project's name as `OLD`, generate `NEW`, and start only `mcp-proxy`:

```bash
OLD=$(docker compose config | sed -n 's/^name: //p'); NEW=mcp-tunnel-$(date +%s)
docker compose -p "$NEW" up -d mcp-proxy && sleep 5 && docker compose -p "$NEW" logs mcp-proxy
```

Look for `mcp-proxy listening` in the output and go on only if it appears. If it is missing, remove the new project with `docker compose -p "${NEW:?}" down` before another attempt, and undo or correct your edit immediately. Stay in this shell, since the remaining steps use both variables.